**Buying guides versus the safety net**

An electronics retailer generates long buying guides. Its client has always included the Claude SDK's fallback middleware, and as soon as the team adds an option for continuing cut-off guides, those requests return errors.

The option is Resumable Messages (beta, header `resumption-2026-10-08`), which lets a paused turn continue from a token, and the middleware is incompatible with it. The fallback middleware returns an error for any request that enables the feature, and the SDK's automatic resuming doesn't work alongside it. The replacement is server-side fallback, where that is available. It comes with a limit the team should plan for: when the SDK resumes automatically, only a turn's first request can fall back on the server, and the resuming requests after it can't.